What cache diagnostics does on Claude Platform is a comparison: it sets a request against your previous one and reports where the prompt prefix changed. The purpose is to explain cache misses in prompt caching, the feature that reuses a cached prompt prefix from a recent request to reduce processing time and cost.